**Q: Does `CLAUDE_CODE_FORK_SUBAGENT=1` do anything in a scripted run? I was told it only matters in an interactive Claude Code terminal session.**

That advice predates Claude Code 2.1.121 (April 28, 2026). That release made the environment variable `CLAUDE_CODE_FORK_SUBAGENT=1` work in non-interactive sessions, and it named two kinds: sessions run through the SDK and sessions started with `claude -p`.

For a script, set the variable in the environment of the command:

```bash
CLAUDE_CODE_FORK_SUBAGENT=1 claude -p "Review the changes in this repository"
```

If the script runs on another machine, such as a build server, run `claude --version` there and confirm that it reports 2.1.121 or later.